**Trimming search results and attaching a score**

Documents returned by a vector search carry attributes that later steps don't need. The Claude Cookbook's Python tutorial on retrieval-augmented generation with Claude and MongoDB (March 2024) drops two of them, the `_id` field and the `embedding` field that holds each document's vector. It also attaches the vector search score to every result under the name `score`, read through `{"$meta": "vectorSearchScore"}`. Both jobs are done in the aggregation pipeline's `$project` stage:

```python
{"$project": {"_id": 0, "embedding": 0, "score": {"$meta": "vectorSearchScore"}}}
```